**`--force`, repeat deletes and the `deleted` message**

The `--force` flag should stay out of any delete of a self-hosted Claude Managed Agents sandbox pod on Kubernetes. It hides the pod and leaves it running. Sending another delete to a pod that shows `Terminating` doesn't always end it sooner. The word `deleted` isn't proof of a stop either: `kubectl` prints it before the pod has stopped, and the old pod can run until the command returns.